For month-end reconciliation, a bookkeeping product wants two things from Claude: run a script that totals expense rows, and have that script itself call the product's ledger lookup tool. The developer finds two similar names in the Claude Models API `capabilities` object and assumes that one is a duplicate.

They answer different questions:

| Field | What `true` means | Claude Haiku 4.5 |
| --- | --- | --- |
| `server_tools.code_execution.supported` | The model accepts at least one version of the code execution tool | `true` |
| `code_execution.supported` (top level) | Code run in that tool can call the request's other tools | `false` |

The second ability is what programmatic tool calling uses. On Claude Haiku 4.5, the totaling script is possible, but a ledger lookup from inside the script is not. To get both, the product needs a model that reports `true` on each field.